Suppose you administer only the organization where your staff use Claude, and your customers already have Enterprise Frontier Safeguards (EFS, in beta). You still can't connect the two organizations yourself. A colleague who is an admin of both must do that step, and then you can configure EFS on your own in the Claude Console. The reason is the prerequisite for linking an internal organization: being an admin of the customer-traffic organization and of each organization linked to it.